Pasting a key into a Java file to try the Claude API on a laptop is the habit to avoid, because API keys should not be hardcoded. The question to ask is whether the program truly has to inject one particular key. If it does, the Anthropic Java SDK provides `AnthropicOkHttpClient.builder().apiKey("your-api-key").build()`. If it does not, as in ordinary local development, the credentials should come from the environment by way of `AnthropicOkHttpClient.fromEnv()`.

```java
AnthropicClient client = AnthropicOkHttpClient.fromEnv();
```